A runtime about to lose support creates a hard deadline, and a modernization facing one has to review changes more lightly, move faster, and openly agree to carry more risk on each change. Projects with more time can review more deeply and cut over more slowly. Stakeholders land at different points depending on their risk appetite and constraints, which is why the choice is worth settling before work begins. Anthropic's article "How to prepare for AI-driven code modernization projects" places this tradeoff in the promotion policy, its name for the agreed, tiered review path.